**`quote-build`: blocked lines and comparables**

`quote-build` in Claude for Manufacturing starts by loading the intake form. It tells Claude to skip any line item that has no quantity or no material, to quote the remaining lines, and to list what is blocked. Next it looks for comparables, which are prior jobs similar to the new one. For each comparable, Claude is to show both what made it comparable and how the new job differs from it.